When several places define an AWS region, the Bedrock clients of the `anthropic` Python SDK 1.x prefer the explicit argument. `aws_region=` is consulted first. The environment variables `AWS_REGION` / `AWS_DEFAULT_REGION` come next, and the region of the boto3 session or `aws_profile` is used last. A deployment that sets `AWS_REGION` therefore overrides the region in its AWS profile. This resolution order applies to `AnthropicBedrock` and to its async counterpart `AsyncAnthropicBedrock`.